`items.id`, in the `anthropic_rate_limits` data source of the Anthropic Terraform provider (public beta), identifies one rate-limit entry. The value is stable within an organization but differs between organizations. It is not the identifier of the rate-limit group, which is `group.id`. To set a workspace's overrides for the entry's group, pass the entry's `id` as `rate_limit_id`.

```hcl
data "anthropic_rate_limits" "batch" {
  group_type = "batch"
}

output "batch_entry_id" {
  value = data.anthropic_rate_limits.batch.items[0].id
}
```